**My understanding is that the polishing round in Anthropic's canvas-design skill is about tightening what exists rather than piling on more elements. Right?**

That's correct. For the refinement pass, the canvas-design skill (in the anthropics/skills repository) instructs Claude to avoid adding more graphics. Claude is to refine what it has already created and make it extremely crisp, while fully respecting the principles of minimalism and the design philosophy, which is the written aesthetic manifesto that Claude produces before making the artwork. The skill names two moves to pass over: adding a fun filter and refactoring a font. In their place, Claude should consider how to make the existing composition more cohesive with the art.